# Worked example: relisting a Claude Code plugin in a team marketplace

A platform team wants to offer an existing Claude Code plugin through its own marketplace, with a different name and label. The plugin's manifest, `.claude-plugin/plugin.json`, contains:

```json
{
  "name": "deploy-tools",
  "displayName": "Deploy Tools",
  "defaultEnabled": true
}
```

The team writes a marketplace entry, the marketplace's record for the plugin. Only the fields relevant to this example are shown:

```json
{
  "name": "acme-deploy",
  "displayName": "Acme Deployment Kit",
  "defaultEnabled": false
}
```

Three values now disagree, and Claude Code resolves each one by a set rule.

1. **`displayName`** resolves to `Acme Deployment Kit`. Display fields in a marketplace entry take priority over the matching fields in the manifest, so the team's label replaces the author's `Deploy Tools` with no edit to the plugin.
2. **`defaultEnabled`** resolves to `false`. The entry overrides the manifest for this field too, so the author's `true` doesn't apply.
3. **`name`**, as used by the `enabledPlugins` setting, is `acme-deploy`. When an entry lists a plugin under a name that differs from the manifest's, `enabledPlugins` goes by the entry name. The manifest name `deploy-tools` is still the namespace for the plugin's components.

The entry above omits `strict`, the field that decides whether an entry may add components such as commands or skills to a plugin that already has a `plugin.json`. It therefore defaults to `true`. Adding `"strict": false` to this entry would leave all three results as they are, because these fields resolve the same way under either setting.